**Q: We provision accounts from a script with nobody in the loop. My understanding is that autoCreate skips the activation email but needs a Licensed user. Have I got that right?**

Yes on both counts, going by the user-and-meeting creation guide in the Zoom plugin for Claude (anthropics/knowledge-work-plugins). The `autoCreate` action on `POST /users` creates a pre-activated Zoom user who is active immediately, with no activation email required. The guide recommends it for automated provisioning and lists automated systems as its best fit.

The licensing condition appears as a comment in the guide's example code, where user type 2 means Licensed and type 1 means Basic:

```javascript
type: userInfo.type || 2,  // 2=Licensed (required for autoCreate)
```

That example returns the new user with `status: 'active'`.